The thinking-preserving form of on-demand compaction (beta `compact-2026-09-04`) keeps thinking in the kept turns valid, but its model support differs by platform. Treat it as unavailable for any model that the docs do not list on the platform in use. On Amazon Bedrock, that applies to Claude Fable 5.2, Claude Mythos 5.2 and Claude Mythos 5.1. The Availability section of `https://platform.claude.com/docs/en/build-with-claude/compaction-thinking-blocks` names the supported models and platforms.